Priya reviews the approval prompts from her travel-booking agent and sees "Allow on flights page?" while the action landed in the hotel tab. Opening a second tab sometimes fails outright too.

Both symptoms come from how her driver reports tabs in the Anthropic TypeScript SDK's beta browser toolset (`browser_toolset_20260801`). The `confirm` callback, which approves or refuses each call, is shown the tab URL from the driver's last `browserState` report. It does not query the browser. The driver therefore has to mark exactly one tab `active`, truthfully, and honor `tab_id` in every member tool that takes one:

```ts
backend.tabs().map((t) => ({ tab_id: t.id, title: t.title, url: t.url, active: t.active }));
// in a member:
await this.backend.click(input.target, input.tab_id);
```

After `new_tab` runs, the new tab must be the only active one. If her report leaves the old tab active as well, the call fails.